Before asking for help with a failed Compliance API delete in the new projects experience, find out whether the project is already gone; a previous call may have removed it. When content remains that you want deleted, your Anthropic representative is the contact, and the message should include the `request-id` response header. These steps apply to project and file deletes that return a 503 whose `error.details.error_code` is `deletion_not_run` or `organization_data_location_unknown`.